**`ConfigChange`, `InstructionsLoaded` and `DirectoryAdded` matchers in Claude Code**

These Claude Code hook events each support a matcher, the string that limits when a hook fires, and each compares it with a different field.

- `ConfigChange` filters on configuration source: `user_settings`, `project_settings`, `local_settings`, `policy_settings`, `skills`.
- `InstructionsLoaded` filters on load reason: `session_start`, `nested_traversal`, `path_glob_match`, `include`, `compact`.
- `DirectoryAdded` filters on how the directory was added: `slash_command`, `register_repo_root`.